**Q: I'm looking for inspiration for my own test set. What sort of problems did the Claude Cookbook use to try out its calculator tool, and how many?**

The sample run in the Python "Tool evaluation" notebook (September 10, 2025) loads 8 numeric tasks from `evaluation.xml`. They cover compound interest, projectile distance, the surface area of a sphere, population standard deviation, pH, a monthly mortgage payment, photon energy, and the larger root of a quadratic equation.

Most prompts spell out the answer format. Six ask for rounding to 2 decimal places, as in "A sphere has a volume of 500 cubic meters. Calculate its surface area in square meters. Round to 2 decimal places." The photon task asks for scientific notation, and the quadratic task asks for the exact value. Format matters because scoring is an exact match: `$11,614.72` was marked wrong against `11614.72`.